One Claude API endpoint lets the Linked billing payment field in and then pays no attention to it. Linked billing is the beta feature through which an app charges Claude usage to a customer's linked Claude organization, and the field in question is `billing_policy`. Acceptance depends on the beta header `user-profiles-billing-2026-10-01` being on the request. The endpoint that behaves this way is token counting, found at `/v1/messages/count_tokens`.